Which dependency does a TypeScript developer add to use Claude through AWS on the service that Anthropic runs, and not on Amazon Bedrock? Support for Claude Platform on AWS comes from npm through `npm install @anthropic-ai/aws-sdk`. The client class it provides is spelled `AnthropicAws`, with only the first letter of `Aws` capitalized. After construction, the object is used exactly like the first-party client and takes bare model IDs such as `claude-opus-5-6`.

```typescript
import AnthropicAws from "@anthropic-ai/aws-sdk";
const anthropic = new AnthropicAws();
```